**Since users already approve things on Claude's approval page, I can skip building my own consent page for connector sign-up, right?**

No, you still need your own. Sign-up with Claude from a connector (in beta) requires a permission screen on your side: the page where a person allows an OAuth client, such as Claude, to access their account with you.

The two pages answer different requests. On Claude's approval page, the person approves your sign-in request to `auth.claude.com`, which asks who they are. Your permission screen covers the other direction, because Claude's request to your authorization server asks for access to the person's account in your product. Approving one doesn't remove the requirement to have the other.